**I assume I need to copy our revenue numbers out of the board decks into a spreadsheet before Claude can use them. Is there a preferred layout?**

You can skip that step entirely. Claude Cowork extracts figures such as quarterly revenue directly from PowerPoint board decks, and the files need no preparation. Point Claude at the folder that holds the decks and state what you want, for example: "Pull our revenue figures from the Q1 to Q4 2025 board decks."

Claude reads each deck and pulls the revenue from it. If you start the task from the Claude Desktop app, leave the app open so Claude can read the local files. Before presenting the results, open one original deck and confirm that the extracted numbers match the slide.